**I changed my Claude plan yesterday, and now Claude Code tells me "Remote Control isn't enabled for this account." How do I clear that?**

Claude Code checked whether Remote Control is available for the account you're signed in with, and the answer came back off. The usual cause matches your situation: cached entitlements that are out of date after a plan change. Sign out and back in to refresh them:

```bash
claude auth logout
claude auth login
```

If you're on an old version of Claude Code, update it too. Remote Control is offered on Pro, Max, Ultra, Team, and Enterprise plans, and on Team and Enterprise an Owner must first enable the Remote Control toggle in Claude Code admin settings.